**Where does the Code Modernization plugin keep track of my decisions, like which rules I confirmed and whether I approved the plan? And where do security results go?**

Three stages of Anthropic's Code Modernization plugin cover this, and the `modernize-status` command inventories all of them. The review stage has `RULE_REVIEWS.json`, from which the status report shows how many flagged rules a person has decided (confirmed, wrong, or needs discussion) and how many are still open. The brief stage has `MODERNIZATION_BRIEF.md`, which contains an approval block, and status reports whether that block is signed. Security results belong to the harden stage, whose artifacts are `SECURITY_FINDINGS.md` and `security_remediation.patch`.